Set-up group direct messages, meaning Slack group direct messages that Claude's use has given an ID in the Claude Tag API (beta, Claude Enterprise organizations only), respond to requests as follows:

* Setup request with no settings object: `200`, as for a read
* Detaching a Claude Tag Bundle that a person attached: allowed
* Settings sent in a setup request or an update: `400`
* Attaching a Bundle: `400`
* Removal: `400`